**Not eligible yet** on the Enterprise Frontier Safeguards (beta) application page means Anthropic didn't approve the application, or the approval ended. If the page says when you can apply again, wait until then and click **Apply again**; otherwise click **Contact support**. A different status, **Setup isn't open for this organization yet**, means you are approved but this organization can't accept the terms. For that one, click **Contact support**.